Traceability, in Anthropic's guide "Zero Trust for AI agents", connects the individual actions captured in logs into complete sequences, linking each agent decision back to the original triggering event. This enables root cause analysis and accountability during incident investigation. The guide separates it from auditing: auditing captures events on the systems and services that agents interact with, while traceability gives insight into the agent actions themselves, including internal actions, tool calls and sub-agent spawns.